**Q: We get lab results in a file every morning. Can the Timebase Historian plugin load those into the historian for us?**

Yes, provided the destination tags already exist. The write-values skill of the Timebase Historian plugin, listed in the Claude marketplace, writes time-series values into existing tags in the Timebase Historian. Lab results are among the inputs its description names, along with manual readings, values from a file or a calculation, and test data. If a tag for the results has not been created yet, adding it is the job of a separate skill in the same plugin, manage-tags, which adds new tags with their data type, description and units.